A Claude Managed Agents session that was created with an enforced spend ceiling can have that ceiling changed at any point until the session is terminated. There are three options: supply a new object to swap in a different ceiling, supply `null` to drop it permanently, or leave the field out so the current ceiling stays. The field that controls this is `budget`, in the body of the beta Update Session request, `POST /v1/sessions/{session_id}`.